**I'm new to this. When Claude Code's `/ship` uses my Azure DevOps credentials, where are they stored on my machine?**

It depends on where the sign-in came from. `/ship` and `/steward`, the Claude Code commands that get a pull request ready, can send git's sign-in to the web API of GitLab, Bitbucket, or Azure DevOps. That sign-in lives in your git credential helper, the program git uses to remember tokens and passwords. Check which helper you have: the `store` helper keeps the sign-in unencrypted on disk.

A token that you paste into a sign-in dialog is handled differently. It's kept in the macOS Keychain or with your Claude login.